Nadia leads a platform group. Her code-review helper for Claude Code has become popular, and she has been emailing its definition file to other teams. One team also wants the helper to reach data held in an outside system.

The helper is a subagent, a specialized assistant with its own system prompt and tool access, and two Claude Code features address her requests. To share subagents across teams or projects, she can distribute them with plugins instead of passing files around by hand. To give a subagent access to external tools and data, she uses MCP servers.

The two needs are separate: plugins get the subagent to other teams and projects, while MCP servers extend what it can reach. For sharing a project subagent with her own team, checking it into version control is the recommended practice.